**Decision guide: repository settings for the review crew's enforce mode**

Four choices are left to a team that runs the pull request review crew (`pr-review-crew` in anthropics/claude-quickstarts) in enforce mode, where the check `review-crew / people` is required.

**Should low risk changes merge with no person?**
If yes, set GitHub's required approvals to 0. GitHub applies one number to every pull request on the branch, and workflows cannot vary it, so the crew's check does the counting: two approvals for high risk, one for medium risk or any proven finding, and none for a low risk change with no finding a test proved. If every change should have a person, keep GitHub's count at 1.

**Should the crew open its stacked fix pull request itself?**
If yes, turn on "Allow GitHub Actions to create and approve pull requests". It is off by default, and enabling it also lets any workflow approve pull requests. If you leave it off, the crew pushes the branch anyway and links in its comment to GitHub's form for opening the pull request.

**How will skipped pull requests merge?**
The crew skips Dependabot's pull requests and those from forks, and so does its recount job, so the required check never arrives from the crew. Either an admin merges them, or a ruleset exception covers those authors. While GitHub Actions is the check's source, a fork can pass the check with a job of that name in a workflow in its own commits, unless your Actions settings hold its runs for approval. The hard gate, which moves the check to your own GitHub App, stops that.

**Should critical paths have cover that is independent of the crew?**
In an organization's repository, the "Required reviewers" rule of a ruleset can ask a team for approvals on paths you choose.